**Knowledge Management and Report: the two tags of the Zoom Virtual Agent API compared**

A tag is a label that groups related API operations. According to the Virtual Agent reference in the Zoom plugin for Claude, the Zoom Virtual Agent API has exactly 2 of them, and together they cover 12 endpoint operations on 9 path templates.

| | Knowledge Management | Report |
|---|---|---|
| Operations | 7 | 5 |
| Path prefix | `/km/kbs/{kbId}/` | `/virtual_agent/report/` |
| Methods used | GET, POST, PUT, DELETE | GET only |
| Subject | Articles and syncs | ZVA engagements, query details, variable details, surveys, transcripts |

ZVA stands for Zoom Virtual Agent.

The sharpest difference lies in the methods. All five Report operations are GET requests. Knowledge Management is the tag under which things are created. On the path `/km/kbs/{kbId}/articles`, GET returns articles (operation ID `GetArticles`) while POST creates an article (operation ID `CreateArticle`). The second POST in the tag is `POST /km/kbs/{kbId}/sync`, which creates a sync request under the operation ID `CreateSyncRequest`. Its companion, `GET /km/kbs/{kbId}/sync/{syncId}`, gets a sync and is named `GetSync`.

Path shape differs too. Every Knowledge Management path carries the `{kbId}` placeholder, and some paths serve more than one method, so its 7 operations fit on 4 path templates. The Report paths contain no placeholders, and each of the 5 serves a single operation. The 4 and the 5 add up to the 9 path templates that the reference counts.